**I got an `available_on_other_model` token from Claude. I figure it's good for a day like the rest, so I'll queue it for tonight's run on a different platform. Fine?**

That plan fails on both counts. In the Resumable Messages beta (header `resumption-2026-10-08`), an `available_on_other_model` token has tighter limits than a normal resumption token, which is the value sent to continue a stopped turn.

| | Normal token | `available_on_other_model` token |
|---|---|---|
| Expires after | 24 hours | 5 minutes |
| Bound to | organization and workspace | organization, workspace and platform |

Use it within 5 minutes, from the organization and workspace that received it, on the same platform that returned it.